**Q: The trade-study-report skill saves the memo as a file and just tells me where to find it, doesn't it?**

No. The trade-study-report skill in Claude for Manufacturing tells Claude to print every document it produces in the reply, in full. Saving a copy to a file as well is fine, as Word or Excel and never `.txt`, but a file instead of the reply is not. The reasoning is that the person reads the reply, and every delimited block and outbound check lives in it. A document that exists only on disk has been neither seen nor checked.